A deploy that happens to coincide with a card-decline spike can be wrongly blamed for it. Anthropic's On-Call Kit illustrates this in its invented web-shop scenario, where a replayed incident was graded as a failure for exactly that mistake. The remedy was an ordering rule: consult the status feed of the upstream payment processor first, and only afterward correlate the spike with deploys. The example records this rule in its `card-declines.md` reference.